How many times must a funder's rulebook be reused before storing it saves money? A nonprofit's grant-writing helper sends the rulebook to Claude with each draft paragraph, and some sessions are very short.

Claude prompt caching charges a premium to write a prefix and a discount to read it. Taking a read at about 0.1× base input price, the totals compare as follows:

| TTL (entry lifetime) | Requests | Cached cost | Uncached cost |
|---|---:|---|---:|
| 5 minutes | 2 | 1.25× + 0.1× = 1.35× | 2× |
| 1 hour | 3 | 2× + 0.2× = 2.2× | 3× |

Two requests are enough on the 5-minute TTL, while the 1-hour TTL needs at least three. The 0.1× figure is an assumption, because read prices differ by model. Claude Opus 5.6 reads at 0.05× and Claude Fable 5.2 at 0.025×, and cheaper reads shift these break-evens proportionally.